Writing a validator is Priyanka's task this week. It should check the metadata files that her team's Model Context Protocol (MCP) servers publish for clients to read before connecting. She has read the accepted proposal twice and still cannot find exact field definitions to code against.

They are kept elsewhere on purpose. SEP-2127, created on 2026-01-21, is an Extensions Track proposal that charters the MCP Server Card extension and names its Working Group and maintainers. A Server Card is a structured document that describes an MCP server for pre-connection discovery. Its normative wire format is maintained in the `modelcontextprotocol/experimental-ext-server-card` repository on GitHub instead of inline in the proposal.

Priyanka should build her validator from https://github.com/modelcontextprotocol/experimental-ext-server-card. That repository holds the Server Card schema, the field definitions, the discovery mechanics and the full security analysis.